# Decision guide: can you list plugin marketplaces, and with which key?

List Plugin Marketplaces belongs to the Claude Plugins API and answers a GET request at `https://api.anthropic.com/v1/organizations/plugin_marketplaces`. Three questions determine how to call it.

**What kind of organization do you have?**

| Organization | Plugins API available? |
|---|---|
| Claude Enterprise, without HIPAA readiness enabled | Yes |
| Claude Platform (Claude Console) | No |
| Any organization with HIPAA readiness enabled | No |

**Which key do you hold?**

| Key | Accepted scope | Condition |
|---|---|---|
| Admin API key | `read:plugins` or `read:org_audit` | Either scope works |
| Compliance Access Key | `read:compliance_org_data` | Accepted only while the Compliance API is enabled |

The key travels in an `Authorization: Bearer $ANTHROPIC_API_KEY` header, where the environment variable holds its value. A key with no organization of its own must always pass the `organization_id` query parameter as well. Send `anthropic-version: 2026-10-21` alongside the credential if you leave out the optional `anthropic-beta: ce-plugins-2026-09-01` header, since a request without the beta header must include `anthropic-version`.

**Do you need more than the first page?** Results arrive newest first, 20 per page by default. If the most recent marketplaces are enough, a single request will do. For the rest, take the `next_page` token from the response, such as `page_MjAyNi0wOS0xNlQxNDowNTowOVo`, and supply it as the `page` query parameter of the following request.